**Q: Oops, I pasted the wrong credential as the setup token for our Claude Enterprise MCP tunnel. I deleted the Secret, so it's dead now, yes?**

It still works. An API key or token stored there by mistake stays valid, and what you do next depends on its type.

If it's a connect token that an install uses, replace the connect token and don't simply revoke it. For anything else, revoking cuts off the credential's other uses, so find those first and then have it revoked. If it was a setup token for a different tunnel, look for it on that other tunnel's page.

On Helm, record which wrong credential the old `tunnel-setup` Secret holds before deleting it. Research preview tunnels in claude.ai follow this only from release 3.0.0.